To get a working reference to the Zoom Apps SDK, a Zoom App has to load the script and avoid redeclaring the SDK's global name. The Zoom plugin for Claude gives these two lines for the job:

```html
<script src="https://appssdk.zoom.us/sdk.js"></script>
```

```javascript
let sdk = window.zoomSdk
```

Without the script tag, the console shows `zoomSdk is not defined`. Writing `let zoomSdk` in place of the second line produces `SyntaxError: redeclaration of non-configurable global property`.